Meeting quality scores in Zoom are retrieved with `GET /metrics/quality`, chat metrics with `GET /metrics/chat`, and CRC port usage with `GET /metrics/crc`. For client data, `/metrics/client_versions` lists client versions, `/metrics/client/satisfaction` lists client meeting satisfaction, and `/metrics/client/feedback` lists Zoom meetings client feedback, with `/metrics/client/feedback/{feedbackId}` getting feedback by ID. The partner-built Zoom plugin for Claude inventories each of these `GET` endpoints under the Zoom Accounts API's Dashboards tag.